A standalone verification skill in Claude Code is one you invoke deliberately, after the artifact exists. It suits cross-cutting checks that don't apply every time, such as a pre-commit security scan, a pre-PR accessibility audit or license-header verification across a repo. The cost is that each invocation is a turn you have to remember to take. Running it after every change signals that you've outgrown the pattern and should embed the check in the producing skill or chain it after another skill.